After each earnings release, an equity analyst reopens the spreadsheets for the companies she follows, updates the numbers and checks whether her conclusions still hold. She would like help that works where she already spends the day.

Claude for Excel is the product one investment customer pointed to for this. Quoted on Anthropic's Claude for financial services page, the customer said its investment professionals "live in data and analytical models, and Claude for Excel meets them there." It listed three uses among its analysts: building and updating coverage models (the spreadsheets kept for companies they cover), separating signal from noise, and pressure-testing their work. The customer described the result as "a step-change in efficiency," which is its own characterization and comes without a measured figure.